`autoModeClassifierModel` in Claude Desktop on 3P, which sets the model for Claude Code's built-in Auto mode safety check, takes the provider's ID for an Anthropic model. If `inferenceModels` is set, the same model must be listed there and in any group's model list. Should the provider refuse the model, the check blocks every action it reviews. IDs for Claude Opus 5, Sonnet 5.5 and Opus 5.5 are ignored and should not be used. Weaker models may allow actions that the default would block.